An engineering manager named Declan learned on a Friday that a teammate's tweak to one of the agent's skills, merged on Monday, had been degrading its work all week. His team already tests Claude Code against sample tasks, but the scores land in a log that blocks nothing.

Those sample tasks are evals, prompts paired with checks that define an acceptable result, and Claude Academy's AI-native SDLC playbook says to gate configuration changes on their results. A skill change that drops the pass rate then gets reviewed before it merges.

Three governance measures go with the gate:
- The pass-rate threshold is enforced as a merge check.
- Runs are logged so that results can be compared over time.
- The team that owns the configuration change approves it.

With the threshold enforced as a merge check, Monday's tweak would have stopped for review if it dropped the pass rate below it.